**Locating a file inside an Artifact version ZIP**

File names that could not be saved or opened safely on every operating system get changed when the Claude Compliance API builds a ZIP archive of an Artifact version. Looking a file up by `original_path`, its path in the version, can therefore miss. Each entry of `files` in the index `files.json` records that path along with `sha256` in lowercase hex, `size_bytes` measured before compression, and `mime_type`. The field to use for lookup gives the path in the archive (top-level folder, `files/`, then the original path) and is called `exported_as`.